A developer at a fleet-maintenance SaaS wrote a shortcut: accept any agent token whose issuer begins with Anthropic's identity domain. A prefix test like that never establishes that the caller is one of his customers.

For workload authorization grants, the short-lived JWTs that Anthropic sends on behalf of agents in Claude Managed Agents (beta, available by request), the `iss` claim must exactly match a customer issuer he stored during onboarding. A customer issuer is the Anthropic URL that identifies the organization running the agents.

He can also consider requiring the `tenant` claim to match the same customer. Claude Managed Agents gives every customer its own issuer URL, but some other issuers serve many customers and tell them apart by `tenant`. In a Managed Agents grant, `tenant` is the ID at the end of `iss`.